Dismissing a finding in Claude Security closes it with a reason: false positive, accepted risk, duplicate, or another reason, plus a triage note if you add one. The dismissal holds across scans. When a later scan reports the same issue, Claude matches it to the dismissed finding and keeps it closed. You can reopen a dismissed finding yourself at any time. Claude Security is in beta on Enterprise plans.